**Q: I installed hookify and made a few rules last week, but I've lost track of which ones exist. Is there a way to see them all at once?**

Yes. The hookify plugin, in Anthropic's claude-plugins-official GitHub repository, includes a helper command that shows all hookify rules configured in the project:

```
/hookify:list
```

Hookify rules are lightweight markdown configuration files that define a pattern to watch for and a message to show when the pattern matches. The `/hookify:list` command is itself a markdown file of instructions for Claude, defined at `plugins/hookify/commands/list.md` in the repository. It tells Claude to find the project's rule files, read each one and report what they contain.